A backend developer at a logistics firm has an agent session that ran overnight, and she wants the record of what happened in it. Her own console logs caught only part of the run.

The Claude API offers a List Events endpoint for Managed Agents sessions, in beta, that returns this history. It is a GET request, and the session's identifier goes into the path as the `session_id` string:

```
GET /v1/sessions/{session_id}/events
```

The response carries a `data` array of `BetaManagedAgentsSessionEvent` objects. Each object has a `type`, such as `user.message` or `user.interrupt`, that says what kind of event it is. The events are ordered by their `processed_at` timestamp, so she can read the session in the order its events were processed. The time, type, order and pagination query parameters are all optional.